**Q: I blocked out two sprints to rewrite every prompt for `claude-opus-5-6`. New model means fresh prompts, right?**

You can likely scale that plan down. If your prompts already run on Claude Opus 5.5, keep them. Change one only where you actually observe a behavior that Anthropic's Prompting Claude Opus 5.6 guide describes, such as an agent reading more than a task needs or calling tools before stating its plan.

Prompts written for a model earlier than Claude Opus 5.5 take one extra step: read the Prompting Claude Opus 5.5 guide first, then turn to the Claude Opus 5.6 patterns.

When you do edit a system prompt, apply the change to new conversations only. A mid-conversation edit can fail the prefix check and return a 400 error.